Acceptance criteria in a feature spec can describe more than the successful run of a feature. They can also cover error cases and edge cases, and they can include negative test cases, meaning statements of what should NOT happen. Covering the happy path, errors, edge cases and these negative cases together is the guidance given by write-spec, a skill in the product-management plugin that Anthropic publishes in its anthropics/knowledge-work-plugins repository on GitHub.